**Q: Do I always have to type `/code-review` myself? I'd love to schedule it, ideally the deep cloud version.**

You don't have to type it. In Claude Code, Claude can start the `/code-review` skill on its own in two ways. If you ask in plain language for a review of your changes, Claude can run the skill. A session-scoped scheduled task whose prompt is `/code-review` also runs the review.

The cloud version is the part you can't schedule this way. A session-scoped scheduled task never launches the cloud review, so schedule `/code-review` without the `ultra` argument. To run a cloud review from a script or CI job, use the `claude ultrareview` subcommand, which waits for the findings and prints them to stdout.